A private Slack channel stays out of Claude's reach unless Claude has been invited to it, while the public channels of the workspace can be read and searched by keyword. The boundary is the view of a workspace member, which is less than the whole of Slack. Anthropic stated this visibility rule in September 2026 for Claude Tag (beta), its product that adds Claude to Slack as a teammate.